**Troubleshooting: a Claude Fable 5.2 request fails or is refused**

This entry covers requests to Claude Fable 5.2 (`claude-fable-5-2`). It separates two request-shape problems, which produce a 400 error, from classifier refusals, which need different handling.

**Symptom: a 400 error on a request that uses tools.**
Look at the `tool_choice` parameter. Its types `any` and `tool` are forced tool use, meaning that they require the model to call a tool. Claude Fable 5.2 rejects both types with a 400 error. The fix is to stop sending either type to this model.

**Symptom: a 400 error on a request that sets sampling options.**
Search the request for `temperature`, `top_p` and `top_k`. Some values of these sampling parameters cause Claude Fable 5.2 to return a 400 error, and the recommended practice is to omit all three. Check shared helper code as well as the call site, in case a wrapper adds one of them to every request.

**Symptom: a classifier refuses the request.**
A classifier refusal can happen on requests to Claude Fable 5.2. The approach for this case is called fallback: the application handles the refusal and then retries the request on another Claude model.

**Symptom: it is unclear what the model supports.**
The Models API lets code query the limits and capabilities of Claude Fable 5.2 programmatically. Use it when a diagnosis depends on what the model's limits or capabilities actually are.